**A quick test before the announcement**

Mei has spent the afternoon wiring a token header between her university lab's machines and the proxy in front of its Claude apps gateway, the self-hosted service that connects Claude Code to a model provider. She wants proof that it works before emailing forty researchers.

Her setup relies on `customHeadersHelper`, the Claude Code settings key (v2.1.341 or later) that names a script printing the header. The test takes two actions on a developer machine: run `/login`, then send a prompt. Claude Code sends the header both when signing in and when calling a model.

If the proxy rejects a request, Mei has two things to inspect. One is the set of paths the proxy must accept without the header: `/device`, `/device/deny`, `/oauth/callback`, `/v1/metrics`, `/v1/logs`, and `/v1/traces`. The other is whether the script failed.